**Should I send an error result for a denied custom tool call?**

*I've always treated tool loops as "every call gets a result from the client". With Claude Managed Agents (beta) in Python, an `agent.custom_tool_use` event can arrive with `evaluated_permission` equal to `deny`. I plan to send a `user.custom_tool_result` that says "permission denied" so that the call isn't left unanswered. Good idea?*

Leave it out. When a Managed Agents custom tool call is denied, the server answers the call itself. Your client has nothing to do: it doesn't execute the tool, and it doesn't send a result event.

In a Python `match event.evaluated_permission:` block, you need working branches only for `"allow"` and `"ask"`. A `deny` value can fall through with no action, and the loop moves on to the next event from `client.beta.sessions.events.stream(session.id)`.